Global or specific? PHP code that traces Claude API calls with OpenTelemetry can bring a tracer provider into play in either way. In the global style, used when printing spans to the console, the provider is registered with `Sdk::builder()` and `buildAndRegisterGlobal()`, after which the Anthropic PHP SDK client (`Anthropic\Client`) is built with an empty argument list. In the specific style, the provider is named when the client is constructed, as the `tracerProvider` entry of the `openTelemetry` option.

```php
$client = new Client(); // provider registered globally beforehand

$client = new Client(openTelemetry: ['tracerProvider' => $tracerProvider]);
```